**Q: Our second Helm install of the Claude Enterprise MCP tunnel stack is named `tunnel-east`. The maintenance commands all say `mcp-tunnel`. What do I change?**

Helm commands assume `values.yaml` and the name `mcp-tunnel`. For an install with another install name, put that name in place of `mcp-tunnel` in every step and command. Reading the server certificate's expiry date becomes:

```bash
kubectl -n tunnel-east get secret tunnel-east -o jsonpath='{.data.tls\.crt}' | base64 -d |
  openssl x509 -noout -enddate
```

Teams on Argo CD or `kubectl apply`, including Kustomize, follow the Helm instructions wherever their tool has none of its own. One exception applies: `kubectl apply` installs always use your own server certificate, so they skip the automatic renewal check and renew it themselves.